Testers of Camille's travel-booking integration keep reporting the same annoyance: each time it sends them to the company website, Claude stops and asks them to confirm with an **Open external link** prompt. She wants the trip to her own site to be smooth once the integration is listed.

When submitting a connector to Claude's Connectors Directory, an author whose connector opens external links can supply allowed link URIs, a list of the destinations the server will request. Claude skips the confirmation for declared destinations. Other web links still work, with a prompt.

The list is optional; without it, users confirm every web link. Camille can enter HTTPS origins such as `https://example.com`, listing subdomains like `https://app.example.com` separately, or a custom scheme such as `myapp:`, which Claude Desktop doesn't open. Her organization must own every entry, and entries it doesn't own are removed during review.